A wedding photographer gets a venue agreement that needs his signature, initials and the date. One of the places to sign sits in an odd corner of the page.

Sign mode in PDF Tools, a plugin in the Claude marketplace, is built for this. He switches into it from the plugin's viewer. It detects signature, initials, printed-name and date zones, which are the spots on the page where those items belong, and gives them visible coordinates that Claude can reason from. He can draw a signature or reuse one saved locally, then place signatures, dates or other text on detected zones or on custom ones.

If the automatic detector is not enough, as may happen with the odd corner, that region can be inspected, previewed and turned into a typed signing zone. The signature then goes there like any other.